**Two reasons to remind an executor later**

Some tasks wrap up in two turns and need no advice, and some executor models already ask for advice dependably on their own schedule. Either situation argues for delaying the reminder that an agent loop sends with Claude's beta advisor tool, where an executor consults a more capable advisor model. For a blend of easy and hard tasks, turn 3 is worth considering. For an executor whose reliable calls typically start at turn 5, for example, pick 6 or higher. The setting you change is `NUDGE_TURN`, your own constant, normally 2.